**Q: I remember `max_iterations` topping out at 20. Is that right, and does launch-your-agent go anywhere near it?**

You remember correctly: the launch-your-agent skill gives 20 as the maximum. `max_iterations` is the iteration bound on a Claude Managed Agents Outcome, the definition of done that pairs a task description with a graded rubric.

The skill's own settings stay well below the ceiling. Its default is 3. It raises the value toward 5–10 only when both conditions are met: the task is genuinely hard to nail, and the cost of a run is acceptable.